A product analyst who builds traffic dashboards for a living is curious how Anthropic measures visits to claude.ai. She recognizes LinkedIn among the entries in her browser and cannot tell which group they fall into.

Anthropic files them under analytics cookies, which enhance the performance of its Services but are not necessary to deliver them. The category comprises:

- `ajs_anonymous_id` and `ajs_user_id`: first-party (Anthropic's own), for performance and analytics, 1 year, on anthropic.com and claude.ai
- Various Google Analytics cookies, with various domains and lifespans
- Four LinkedIn cookies on anthropic.com and claude.ai: `li_giant` (7 days) and `oribi_cookie_test` (session) for conversion tracking analytics, plus `oribili_user_guid` (1 year) and `ln_or` (1 day) for analytics

To control how her personal data is shared or used, she can click "Settings > Help > Your privacy choices" in the overflow menu of claude.ai.